**Slow tests that hold up every edit**

Kenji builds a game engine, and his test suite takes minutes. Running it after each edit makes Claude Code wait. Sending it off to a log file means Claude never learns when it breaks.

Command hooks, shell commands that Claude Code runs on events, have two background options. `async: true` runs the hook in the background without blocking. `asyncRewake: true` also runs it in the background, and wakes Claude if the hook exits with code 2. Claude is then shown the hook's stderr, or its stdout if stderr is empty, as a system reminder, so it can react to a long-running background failure.

```json
{
  "type": "command",
  "command": "/path/to/run-tests.sh",
  "asyncRewake": true
}
```

Kenji's script should print failures to stderr and exit with code 2. Both fields are ignored on the `Interrupt` event.